A grant-finding agent for nonprofits hops through many web searches per question. Its developer proposes letting Claude's code run the searches and sift the hits, and a manager asks for evidence that answers will not get worse.

The proposal describes programmatic tool calling on the Claude API, where Claude writes code that calls tools in a code execution container and filters data before it reaches the context window. On agentic search benchmarks such as BrowseComp and DeepSearchQA, adding it on top of basic search tools improved performance by an average of 11 percent while using 24 percent fewer input tokens. Those benchmarks test multistep web research and complex information retrieval.

To try it, the developer picks a supported model such as `claude-opus-5-6`, includes the code execution tool (`code_execution_20260120` or later) and sets `"allowed_callers": ["code_execution_20260120"]` on the custom search tool.